**Claude Enterprise: am I looking in the wrong app?**

*A friend on the API side told me to grab the compartment ID from the Claude Console's workspace dropdown. We're a Claude Enterprise org, though. Same place?*

Your value is in claude.ai. A Claude Enterprise organization has a single compartment ID, so there is only one value to copy for the AWS KMS key policy condition used with Anthropic CMEK (customer-managed encryption keys).

In claude.ai, go to **Organization settings** and open the Data and privacy page at https://claude.ai/admin-settings/data-privacy-controls. Find your key in the **Encryption keys** section and copy the compartment ID from it. That ID then goes in the `kms:EncryptionContext:anthropic:compartment_uuid` array of the `AllowAnthropicCMEKCrypto` statement, alongside the separate check on your Anthropic organization ID.